**Q: My deploy job needs Claude to see a database URL that I keep as a GitHub secret. I think I can hand it over through the settings JSON of the Claude Code Base Action. Does that work?**

Yes, it does. The Claude Code Base Action passes custom environment variables to Claude Code through the `env` object inside its `settings` input. Values in that object are available during the Claude Code session, and they can reference GitHub secrets, such as `"${{ secrets.STAGING_DB_URL }}"`.

```yaml
- name: Deploy with custom environment
  uses: anthropics/claude-code-base-action@beta
  with:
    prompt: "Deploy the application to the staging environment"
    settings: |
      {
        "env": {
          "ENVIRONMENT": "staging",
          "DATABASE_URL": "${{ secrets.STAGING_DB_URL }}"
        }
      }
    anthropic_api_key: ${{ secrets.ANTHROPIC_API_KEY }}
```